Claude for Google Workspace, Anthropic's beta add-on for Google Docs, Google Sheets and Google Slides, lets users set preferences for how Claude works. A user can tell Claude how they build a model or how they draft a memo, for example, and Claude works that way the next time.